Claude Code is Anthropic's agentic coding tool, and Anthropic says it can automate the exploration and analysis phases of COBOL modernization, the phases that consume most of the effort in updating legacy COBOL applications. Anthropic lists four capabilities for this work. The tool can map dependencies across thousands of lines of code, document workflows that nobody remembers, identify risks that human analysts would need months to surface, and supply teams with the deep insights required for informed decisions.